A surgeon at a small practice dictated an operative report late on Friday, and her biller is out until Wednesday. She wants the procedure codes for that one visit worked out now, so the claim is ready to go.

Anthropic's procedure-coding skill, kept at `plugins/healthcare/skills/procedure-coding` in the anthropics/healthcare GitHub repository, is written for this task. It turns a single encounter's clinical documentation into the CPT and HCPCS Level II procedure codes that a professional coder would put on the claim. CPT covers physician services and procedures, and HCPCS Level II covers supplies, devices and non-physician services that CPT leaves out.

She can give Claude the report and say "code this op note". The skill also names "code this encounter for procedures", "what CPT codes apply" and "assign HCPCS codes" as requests it is meant for, and it handles visit notes as well as operative reports.